When an attempt in a Claude API eval ends with nothing to grade, writing it to `results.jsonl` does three kinds of damage. The row fills the `(case, rep)` slot for that case and repetition, it blocks resume, and it counts a plumbing fault against the model. Such an attempt should instead be labeled with its failure class, which is a timeout, a harness/serving error or a served-model mismatch, and stored in a separate sidecar file named `errors.jsonl`.